How closely does an organization's Claude configuration follow the security controls that Anthropic recommends? The answer is available in claude.ai under Organization settings, on a page built for that comparison. Someone scanning the sidebar should look for "Security posture". After selecting it, the heading on screen reads "Security Center", which confirms that the right page has loaded despite the change in wording.